For a university library's catalog assistant, the connection and certificates work, yet calls to the catalog server never arrive. The proxy log shows a line of this form:

```
IP validation failed: <ip> is not a private address
```

In MCP tunnels on Claude Platform (research preview), the proxy writes this when the upstream MCP server's hostname resolves outside the RFC1918 private ranges: `10.0.0.0/8`, `172.16.0.0/12` and `192.168.0.0/16`. By default it dials only those ranges, as SSRF protection.

If the catalog server's address is legitimate, add the narrowest CIDR that covers it to `upstream.allowed_ips` in the proxy configuration. That setting replaces the RFC1918 default instead of extending it, so also list any private ranges that other upstream MCP servers use. Avoid `0.0.0.0/0` outside local testing, because it turns SSRF protection off completely.